**Claude Pro as a consumer service**

Claude Pro is a subscription to one of Anthropic's consumer services. When Anthropic summarized its Consumer Terms of Service update effective May 1, 2024, Claude Pro was the example it named. That update clarified how users could pay for and manage a consumer subscription if they had purchased it via an app.